A draft Agent Skill for Claude Platform points Claude to `reference\guide.md` and then says that pypdf, pdfplumber, PyMuPDF or pdf2image could all be used. A reviewer should flag both lines. The backslash path needs forward slashes, and the open-ended library list needs to shrink to a default. These two faults are the anti-patterns to avoid when authoring Agent Skills: Windows-style paths and offering Claude too many options.